**Q: Exactly which mouse and keyboard messages does Zoom's Windows Meeting SDK pass back from the video area?**

The Zoom plugin for Claude lists eight forwarded messages for Custom UI mode, the mode in which your app supplies its own meeting window:

```
WM_MOUSEMOVE, WM_MOUSEENTER, WM_MOUSELEAVE,
WM_LBUTTONDOWN, WM_LBUTTONUP, WM_RBUTTONUP,
WM_LBUTTONDBLCLK, WM_KEYDOWN
```

The forwarding exists because the Zoom Meeting SDK for Windows renders video in a child window whose own WndProc (window procedure) intercepts input, so your parent window's WndProc never sees events on the video area. The SDK sends these messages back to your app through callbacks, and clicks on the video are handled in `onWindowMsgNotification`.